# Experiment protocol: an effort sweep for Claude Fable 5.2

**Purpose.** An effort sweep runs the same evals at several effort levels to find the right level for each workload. Effort is the Claude API setting that determines how much the model thinks and how many tokens it uses.

**Why earlier results don't count.** A sweep done on Claude Opus 5.5 or Claude Fable 5.1 doesn't settle the question for Claude Fable 5.2. The ordering of the levels is the same across Claude models, yet the thinking produced at each level can differ, so the sweep is repeated.

**Baseline.** Use `high`, the default for Claude Fable 5.2 on the Claude API. Most of the capability gain is available there, and improvements above it are uneven and task-dependent.

**Starting hypotheses.** Group your eval cases by workload and note the level expected to fit each group:

- Quick back-and-forth, well-specified tasks and high-volume work are expected to fit `low`.
- Chat, interactive coding and everyday knowledge work are expected to fit `medium`.
- Research, hard coding, agentic work and long unattended runs are expected to fit `high`.

**Procedure.** Run each group at the baseline and at the neighboring levels. Record the score, the tokens used and the time per turn, and base every move up or down on those results.

**The `max` run.** Measuring the model's ceiling is one of the purposes of `max`, so a run at that level can serve as an upper reference. Expect slow turns and heavy token use. For real workloads, `max` is for the rare task where time and tokens don't matter, most reasonably an open-ended problem such as scientific discovery or mathematics.